**A call denied by the `auto` policy after a stop**

Some primary-thread stops in Claude Managed Agents (beta) with async tools still permit new calls and keep scripts open through your next message, which the agent may read while they remain open. That group covers `compaction_limit_reached_error`, `tool_use_limit_reached_error`, `billing_error`, and other `session.error` events from a model request with a `retry_status` of type `exhausted`. A call can nonetheless be denied under the `auto` permission policy because of the error itself. The stop with that caveat is `billing_error`.